**Q: Cache hits dropped the week we started using thinking. Coincidence? Also, can I mark the thinking block itself as cacheable?**

It may well be related. Thinking and prompt caching interact on Claude Platform: when a request uses thinking, certain things invalidate the prompt cache, so thinking belongs on your list of suspects when hits disappear.

As for the second question, a thinking block can't hold a cache breakpoint (the `cache_control` marker). The Claude API rejects the attempt with a 400 `invalid_request_error`:

```text
messages.{i}.content.{j}.thinking.cache_control: Extra inputs are not permitted
```

Put `cache_control` on a later block instead. The thinking that comes before that block is cached along with it, so the reasoning is covered without a marker of its own.